An agent that is meant to cut out and re-examine parts of a picture needs the original file and software that can process it. For Claude Fable 5.1, both belong in the container that the agent is given for vision work. Put the raw images or videos in it, then add basic image-processing libraries. Two libraries that serve as examples of this kind are PIL and OpenCV.